Global endpoint pricing arrived on two platforms that offer Claude models: Amazon Bedrock and Vertex AI. Anthropic introduced it on September 29, 2025, the launch day of Claude Sonnet 4.5. The change did not extend to the Claude API, and Anthropic stated at the time that Claude API pricing was unaffected.